Executing a truncated tool call is the mistake to avoid when you write your own tool loop for the Claude API in Go. Any stop other than `tool_use` can leave a call unfinished. The safe sequence is to resume a paused turn if there is one, exit on every other stop reason, and only then run tools.

```go
if resp.StopReason == anthropic.StopReasonPauseTurn {
    continue // resume; cap consecutive resumes in real code
}
if resp.StopReason != anthropic.StopReasonToolUse {
    break
}
// tools run here
```

The Go SDK constant that opens the way to execution is `anthropic.StopReasonToolUse`.